An application that lets Claude work on files needs handler code for four kinds of request: showing a file or directory, replacing old text with new text, creating a file, and adding text at a given line. None of the four can be left out, because the developer's application is what runs them. In the Claude API's text editor tool, these operations carry the command names `view`, `str_replace`, `create` and `insert`, in that order.